**Am I right that the VideoDB connector for Claude can delete things too, and isn't limited to reading and creating?**

Yes, you're right. The tool list for the VideoDB connector in the Claude marketplace includes seven deletion tools:

- `delete_audio`
- `delete_collection`
- `delete_image`
- `delete_index`
- `delete_scene_index`
- `delete_understanding`
- `delete_video`

Going by their names, they cover media (audio, images and videos), collections, and the items called index, scene index and understanding. `delete_index` and `delete_scene_index` are listed as distinct tools. These sit in the same list as creation tools such as `create_collection` and `create_index`.